**The 24-hour window for saved MCP tunnel OAuth metadata**

The 24-hour window is the longest that Claude can keep using its saved OAuth metadata after a failed read. It applies to Claude Enterprise MCP tunnel connectors that use a Tunnel OAuth configuration or split metadata, where the MCP server's metadata and the authorization server's metadata are saved together. A failure on either read is enough. During the window, a correction to either document, for example to `resource`, has to wait.